Picking a first effort level is usually a matter of accepting what the Messages API applies when none is sent. That means `high` for Claude Opus 5, Claude Fable 5 and Claude Fable 5.1, and `medium` for Claude Haiku 5.5, Claude Sonnet 5.6 and Claude Opus 5.5. The shortcut breaks down on Claude Opus 4.7 and Claude Opus 4.8, which also fall back to `high` but are recommended at `xhigh` for coding and agentic use cases. Effort controls how many tokens Claude spends, and the field that overrides each model's default is `output_config.effort`.